**Hermoso Creators & Affiliates: an overview**

Hermoso Creators & Affiliates is a plugin in the Claude marketplace, listed at claude.com/marketplace/plugins/hermoso-creator-campaigns. Its listing names three areas of work: influencer marketing, UGC (user-generated content) campaigns and affiliate programs.

The plugin has four parts. One is Hermoso Creator Campaigns, which connects to app.hermoso.ai. The other three are skills, named find-creators, review-campaign-posts and run-creator-campaign, which cover looking for creators, reviewing what they submit and setting up a campaign.

A creator campaign is an arrangement in which a brand pays creators for posts. The listing describes three ways for that pay to be calculated, which it calls payout models. Under the first, creators are paid per 1,000 verified views. Under the second, they are paid per approved post. Under the third, their pay comes from a pool.

The plugin also lets a brand look for creators who post about its niche. Those creators are listed in alphabetical order with their public counts beside them, and the listing states that the list carries no rating. A brand can keep a shortlist of the creators it finds.